Eligibility for the Claude API credits included with subscriptions is limited to Claude Max, Ultra, and Team plans that are active and in good standing. A new subscriber can claim the credits after 7 days on an eligible plan. Three plans are not eligible at all: Free, Pro, and Enterprise.